A notice told Devon, a freelance translator, that the phone-to-computer assistant he relied on was going away. He wanted to save its notes about his clients but feared that exporting them would wipe the originals, or that they had already been moved without his say.

The notice concerns Dispatch, the retired limited beta feature in Claude Cowork. For at least 30 days after the notice appeared in Dispatch, Devon can copy his Dispatch data to a project, download it, or do both. Which of these he gets depends on his plan and his organization's restrictions.

Neither option changes or deletes the data in Dispatch. His memory and chats also don't move unless he chooses to move them, so keeping a copy takes action on his part in Claude Desktop, under Settings > Desktop app.